**`block_type` helper in the Rust MCP client**

`block_type` is a small function in `mcp-client-rust`, the Model Context Protocol (MCP) tutorial client for Rust, that returns the `type` of a Messages API content block. The client keeps blocks as raw `serde_json::Value`s, so the helper looks up the `"type"` key and reads it as a string. A block that has no `type` produces an empty string through `unwrap_or_default()`.

```rust
fn block_type(block: &Value) -> &str {
    block
        .get("type")
        .and_then(Value::as_str)
        .unwrap_or_default()
}
```